# Three reporting surfaces with similar names on Claude Platform

Developers who look for "analytics" or "usage" among Anthropic's organization endpoints meet three different things. Two of them are reached through `client.beta.organization`, the namespace that holds the Admin API in every Anthropic SDK released from August 26, 2026 on (the `ant` CLI equivalent is `ant beta:organization`). The third has no SDK method at all.

| Surface | How to reach it | Notes |
| --- | --- | --- |
| Usage and Cost Analytics API | `.analytics.usage`, `.analytics.cost` | Serves Console and Claude Enterprise organizations alike |
| Claude Enterprise Analytics API | `.analytics` | For Claude Enterprise organizations |
| Older usage and cost reports | Raw HTTP only | Legacy, still supported |

**The shared accessor.** The first two rows both hang off `.analytics`, which makes them look like one product. They are separate APIs. A Console organization that sees `.analytics` in autocomplete should not conclude that everything beneath it is Enterprise-only: `.analytics.usage` and `.analytics.cost` serve it too.

**The Enterprise group.** Current SDK releases place the Claude Enterprise Analytics API beside other endpoints for Claude Enterprise organizations: RBAC groups and roles (`.rbac_groups`, `.rbac_roles`) and spend limits (`.spend_limits`). A Claude Enterprise organization does not call these with an `sk-ant-admin` key. Its primary owner creates a scoped key in claude.ai with the matching scopes; reading custom roles, for instance, uses `read:members`.

**The legacy pair.** Two Admin API paths predate the Usage and Cost Analytics API:

```text
GET /v1/organizations/usage_report/messages
GET /v1/organizations/cost_report
```

Existing integrations that depend on them keep working, since both remain supported. Searching an SDK for wrappers is fruitless, because the SDKs omit them, and any caller has to issue the HTTP request directly against `https://api.anthropic.com`.